**Glossary: AWS terms that a Claude Managed Agents developer meets on Amazon Bedrock**

Claude Managed Agents is available in beta on Amazon Bedrock, where AWS operates and bills it. Several concepts from the Claude API version take an AWS form there.

**Amazon Resource Name (ARN).** The kind of identifier that a session's `environment_id` holds. Amazon Bedrock has no environments API, so the ARN itself selects the sandbox, and you supply one each time you create a session.

**AgentCore Runtime.** The service that runs the agent's built-in tools inside your AWS account and gives every session a container of its own. To use it, put the ARN of the runtime, or the ARN of one of its endpoints, in `environment_id`.

**AgentCore Gateway.** The form that an MCP server takes on Amazon Bedrock. An agent refers to a gateway by ARN, where the Claude API guides use a URL. The gateway keeps the credentials for its tools and decides what the tools are named. Credential vaults are not offered on this platform.

**Inference profile ID.** The value of a new agent's `model` field, such as `us.anthropic.claude-sonnet-5-5` in a US region. It is one of two things that an agent definition needs on Amazon Bedrock.

**Execution identity.** The second requirement. The `execution_identity` field names the IAM role that the agent's sessions run as, unless a session names a different role.

**Amazon S3 bucket.** One of the places where a session's input files can live. Because there is no Files API, a new session names its files and folders in the sandbox or, when the sandbox is AgentCore Runtime, in S3 buckets. GitHub repository resources are not available as another route.